**Where to find each detail of a Managed Agents deployment**

Identity details of a deployment (a configured agent instance in the Claude Managed Agents beta) show up in the example response as `id`, for instance `depl_011CZkZcDH3vPqd7xnEfwTai`, plus `type` set to `"deployment"`, `name` and `description`. State and timing appear in `status` (`"active"` in the example), `paused_reason`, `archived_at`, `created_at` and `updated_at`. The configuration sits in `agent`, `environment_id`, `vault_ids`, `initial_events`, `resources`, `metadata`, `schedule`, `budget` and `async_tools`, shown as `{"type": "disabled"}`. All of these come from the Claude API's example for Get Deployment, `GET /v1/deployments/{deployment_id}`.